**My custom Agent Skill calls our pricing API and runs `pip install` on startup. Why would that fail through the Claude API?**

Both steps run into limits of the environment. Agent Skills, which are folders of instructions, scripts and resources that extend Claude, execute inside the code execution container when you use them through the Messages API. That container has no network access, so a Skill's script cannot make external API calls, including the one to your pricing service. It also doesn't allow runtime package installation: the only packages a script can use are the ones already pre-installed in the container.

Rework the Skill so that it needs neither. Check its imports against the packages available to the code execution tool, and remove any step that depends on reaching an outside service.